When Rafael listed his accounting connector for Claude, he typed an OAuth client ID and secret into the developer portal. He is now preparing automatic sign-in for business customers and assumes those saved credentials will carry over.

They won't. Sign-ins through Enterprise Managed Auth, available on Claude Team and Enterprise plans, don't use a client ID and secret entered in the developer portal. The feature needs Claude registered through a Client ID Metadata Document or a client that Anthropic set up for the server's URL. A developer whose registration was done through the portal should email `mcp-review@anthropic.com` and include two things: the listing's name and its exact server URLs. The secret must not go in the email. Rafael copies the URLs precisely as they are and leaves the secret out of his message.